`ant beta:worker run` is the single-session worker command in the `ant` CLI for self-hosted Claude Managed Agents (beta). It handles one session that has already been claimed, and then it exits. Use it as the entrypoint of a per-session sandbox, meaning a sandbox that exists to serve one session.

```bash
ant beta:worker run
```

Claiming work items from the environment's queue is the job of the other command, `ant beta:worker poll`.